On a Kubernetes cluster at a ski resort, the tunnel stack for a Claude Enterprise MCP tunnel was installed with Helm, and a developer must identify the certificate authority (CA) it uses. He has no certificate file on his laptop.

For a Helm install on release 3.0.0 or later that doesn't use its own server certificate, the CA certificate is in the `mcp-tunnel` secret, base64-encoded. One command extracts, decodes and fingerprints it:

```bash
kubectl -n mcp-tunnel get secret mcp-tunnel -o jsonpath='{.data.ca\.crt}' | base64 -d |
  openssl x509 -noout -fingerprint -sha256 | cut -d= -f2 | tr -d : | tr A-F a-f
```

The 64 hexadecimal characters identify the CA under **Certificates** on the tunnel's page. Argo CD and `kubectl apply` installs, including Kustomize, use the same command. An install with another name puts that name in place of `mcp-tunnel`. Before 3.0.0, the Anthropic account team provides the fingerprint.